Both Claude resolution tiers, standard and high-resolution, leave an image alone when it already fits their limits. Three square sizes illustrate this: 200x200 px costs 64 visual tokens, 1000x1000 px costs 1,296, and 1092x1092 px costs 1,521, a visual token being a 28×28-pixel patch. None of the three is resized, and the counts match whether the model is Claude 4.7 or later (high-resolution tier) or any other Claude model (standard tier).